**`ANTHROPIC_CUSTOM_MODEL_OPTION` in Claude Code**

`ANTHROPIC_CUSTOM_MODEL_OPTION` adds a model ID as a custom entry in Claude Code's `/model` picker. It makes a non-standard or gateway-specific model selectable without replacing the built-in aliases. The companion variable `ANTHROPIC_CUSTOM_MODEL_OPTION_SUPPORTED_CAPABILITIES` lists the capabilities that the custom model supports, separated by commas, for example `effort,thinking`. Replace the placeholder with a real ID:

```bash
export ANTHROPIC_CUSTOM_MODEL_OPTION="<model-id>"
export ANTHROPIC_CUSTOM_MODEL_OPTION_SUPPORTED_CAPABILITIES="effort,thinking"
```